Rolling forecast updates, variance commentary, flux analysis and board-packet assembly are the four finance artifacts that Anthropic names for its hands-on demonstration of Claude Cowork. A finance professional who wants to watch Cowork work through these items will find the demo in an on-demand webinar featuring Anthropic's Lisa To and Tim Ross, titled "How finance teams use Claude Cowork".